**Q: A colleague told me the OneSignal connector for Claude has no export tools and can't touch custom events. True?**

No, your colleague is mistaken on both points. The OneSignal MCP server, listed in the Claude marketplace as a connector to OneSignal's customer engagement platform, has two tools for exporting data as CSV (comma-separated values): `export_audience_activity_csv` and `export_subscriptions_csv`. As the names indicate, one concerns audience activity and the other concerns subscriptions. Custom events also have two tools, `create_custom_events` and `get_custom_events`, so the server's tool list covers both creating custom events and getting them.